`/client-comms-log`, the skill for recording client contacts in the legal-clinic plugin of Anthropic's claude-for-legal repository, has an integration with the plugin's `/deadlines` skill. If a communication being logged established a deadline, the skill tells Claude to offer this command:

```
/deadlines --add
```

The skill's own example of such a communication is "client said they need to respond by Friday". Claude is told to offer the command, and the condition is that the contact set a deadline.